The `is_error` flag on a `tool_result` block, the block that answers a tool call, covers both ways a batch of dependent parallel calls can end unfinished on the Claude API. One case is a call skipped because a sequential run halted at its first failure. The other is a call that ran concurrently and failed because its prerequisite had not completed. Each gets `is_error: true`. For the concurrent failure, the result carries the natural error message, and Claude (for example `claude-opus-5-6`) reissues the call on the next turn.